**Removing one version of a skill with the Claude API**

When a single version of a skill needs to be deleted through the Claude API, send an HTTP `DELETE` request to the path `/v1/skills/{skill_id}/versions/{version}`. The first placeholder selects the skill, and the second selects which of its versions goes away. This operation is named Delete Skill Version, and it is listed among the beta endpoints of the Claude API reference.